The portfolio-rebalance-review skill in Anthropic's Claude for Financial Advisors plugin has Claude ask for agreement to save a portfolio once per conversation. The request comes as late as possible before the save, after the saved-portfolio listing and the security search have returned. It goes last in the message so that a bare "yes" plainly answers it, and Claude then ends its turn. After the advisor agrees, later saves in that conversation proceed without asking, including the proposed book saved in Step 4b, and Step 6's close still names each one.